A brand-monitoring agent visits unfamiliar forums. One page sets its title to a sentence of instructions aimed at AI agents, and its address contains similar wording. The developer assumed tab labels were harmless metadata because they passed the API's validation.

With the browser use tool (`browser_toolset_20260801`), your application lists open tabs in a `browser_state` block, and the API renders them into text Claude reads. Titles and URLs come from the page, which makes them a prompt-injection surface: a place where page-written text can try to steer Claude.

The API does enforce limits, such as 4,096 characters per `title` or `url` and no control characters. Those limits are a minimum, not a defense, and a short hostile sentence fits within them. Tab URLs are rendered verbatim, so sanitize page-supplied URLs in your executor before populating `tabs`. Suspicious titles are worth truncating or dropping.